**Q: I've used artifacts in Claude Code for a while. Am I right that the artifacts Claude Cowork makes now are the same thing?**

Yes. According to Anthropic's claude.com changelog, Claude Cowork now makes the same artifacts you get elsewhere in Claude, and that kind launched first in Claude Code. The changelog calls them standard artifacts and says they are generally available. An artifact created in Cowork works like any other artifact in Claude, so the type you know from Claude Code is the type Cowork produces. The exception is an organization with customer-managed encryption keys, zero data retention, or a HIPAA-ready configuration, which keeps using live artifacts.